**How to list every permission an RBAC Role grants (Claude API)**

A Claude Enterprise organization can read what one of its RBAC (role-based access control) Roles grants by calling List RBAC Role Permissions. The RBAC Roles API is available to Claude Enterprise organizations only.

**1. Send the first request.** Put the role's ID in the `rbac_role_id` path parameter of `GET /v1/organizations/rbac_roles/{rbac_role_id}/permissions`. The optional `limit` query parameter sets the number of items per page. It accepts 1 to 1000, and a request that omits it uses the default of 20.

```bash
curl "https://api.anthropic.com/v1/organizations/rbac_roles/$RBAC_ROLE_ID/permissions?limit=100" \
    -H 'anthropic-version: 2026-10-21' \
    -H "Authorization: Bearer $ANTHROPIC_API_KEY"
```

**2. Read the rows.** The `data` array holds RBACRolePermission objects with three fields. The `type` field is always `"rbac_role_permission"`, `resource` says what the permission applies to, and `action` names the action granted on that resource.

**3. Check for more results.** The boolean `has_more` indicates whether results exist beyond the current page. The `next_page` field is either null or an opaque cursor string.

**4. Request the next page.** Pass the `next_page` value back unchanged as the `page` query parameter. The response field and the request parameter have different names: you read `next_page` and you send `page`.

```bash
curl -G "https://api.anthropic.com/v1/organizations/rbac_roles/$RBAC_ROLE_ID/permissions" \
    --data-urlencode "limit=100" \
    --data-urlencode "page=$NEXT_PAGE" \
    -H 'anthropic-version: 2026-10-21' \
    -H "Authorization: Bearer $ANTHROPIC_API_KEY"
```

Repeat steps 2 through 4 until `has_more` is false, collecting each page's `data` as you go.